Besides its search and enrichment tools, the Enrichley plugin for Claude includes a group of account, job and reference tools. Their names refer to account status, business context, the list of jobs, job status, job metadata, the result schema, download instructions and a usage guide. The tools in this group include:

```
enrichley_get_account_status
enrichley_get_business_context
enrichley_list_jobs
enrichley_get_job_status
enrichley_get_job_metadata
enrichley_get_result_schema
enrichley_get_download_instructions
enrichley_get_usage_guide
```